**Decision guide: data flowing through an MCP tool in TypeScript SDK v2**

Anthropic's mcp-builder skill (anthropics/skills repository) lists quality checks for Model Context Protocol (MCP) servers written with v2 of the TypeScript SDK. Several of them depend on what a given tool does.

**If the tool calls an upstream service:** give the request a timeout and pass it `ctx.mcpReq.signal` from the handler context.

**If upstream data ends up in `structuredContent`,** the structured part of a tool result: validate that data. Strict TypeScript with no `any` applies to the code throughout.

**If the result includes `structuredContent` at all:** put the same data in the result a second time, serialized as JSON text.

**If you are considering an `outputSchema`:** ask whether the tool always returns JSON. The checklist allows the schema only on tools that do.

**If the tool lists or searches:** paginate it. The tool takes `limit` and `offset`, and its response includes `next_offset`. The guide's self-check script calls a search tool with a `limit` like this:

```typescript
const search = await client.callTool({
  name: "example_search_users",
  arguments: { query: "john", limit: 5, response_format: "json" }
});
```

**If a response would exceed `CHARACTER_LIMIT`:** return fewer items so that it stays under the limit.

**If unknown arguments should be refused:** define the input with `z.strictObject`. In every case the input is a Zod object schema with constraints and `.describe()` text.

**If the call fails:** write an error message with two parts, what went wrong and how to recover.